A parts-finder agent for a vintage-motorcycle shop looks up which components fit which bike. To choose between Claude models, its developer pulled twenty ordinary questions from the logs, saw every model handle them, and was ready to pick the cheapest.

That sample measures the median, while the bill on Claude Platform is set by the tail, meaning the few hardest tasks. Compare candidate models on the hardest tenth of your tasks instead: for this shop, the obscure frames and discontinued part numbers. The tail matters even when every task succeeds. In a 20-problem WideSearch run that Anthropic measured, two problems carried 43% of the spend. The developer should rank the logged questions by difficulty, take the top tenth, and compute each Claude model's cost per completed task on that set.